**Coming from plain request/response APIs here. With Claude Managed Agents, what do I build, and what goes back and forth once things are running?**

Two objects make up the basic pattern in Claude Managed Agents (beta). The first is an Agent, a persisted configuration that holds the model, system prompt, tools, MCP servers and skills. The second is a Session, which you start with a reference to that Agent.

Once a session is running, traffic moves in both directions. The session streams events back to your application, and your application sends user messages and tool results in. Your code therefore has to read an event stream and send those two kinds of input, while the description of what the agent is stays in the saved Agent config.